The "Lightweight CRM" is a reference file in the crm-autopilot skill of Anthropic's Small Business plugin, kept in the GitHub repository anthropics/knowledge-work-plugins. It covers business owners who have no CRM (customer relationship management system) at all, a group it describes as "a large share of this segment." According to the file, telling such an owner to go buy HubSpot is not an answer. Claude is instead told to build the owner a CRM in a spreadsheet or in Notion and to maintain it exactly the same way as it would a HubSpot account.